Evaluating a Claude-powered app produces three kinds of information: how each case scored, what the conversation looked like, and which attempts broke before anything could be graded. The default layout of the `/claude-api build-eval` workflow gives each kind its own location within a run's output directory. Scores go in `results.jsonl`. Transcripts go in the `traces/` folder, one file per case and repetition, named `<id>_rep<k>.json`. Attempts with no scorable output are kept apart in a sidecar called `errors.jsonl`.